Vaults in Managed Agents (beta) expose both an `archive` method and a `delete` method, as do four other resources: Environments, Sessions, Credentials and Memory Stores. In Python and TypeScript the pairs appear as `client.beta.vaults.archive` and `client.beta.vaults.delete`, with the same two verbs under `environments`, `sessions`, `vaults.credentials` and `memory_stores`. Other resources are more limited; Agents and Session Threads, for instance, can only be archived.